**Q: How do I authenticate against the Zoom Scribe API? Is there a particular kind of token I need?**

Scribe, Zoom's file-oriented transcription API, takes a Build-platform JWT (JSON Web Token) as a bearer token. That is how the Scribe skill in the partner-built Zoom plugin, part of the `anthropics/knowledge-work-plugins` repository on GitHub, documents it. The skill specifies three properties for the token. The signing algorithm is `HS256`. The issuer claim holds the Build-platform credential identifier that the Scribe API uses. The expiration should be kept to one hour or less, so a one-hour token is the longest the skill advises and shorter lifetimes also fit its guidance.